**Same sandbox, different expiry time**

Luis is debugging an agent in which Claude's script pauses to request data from his application. His logs show an expiry time that changes between responses, and he worries that each turn starts a fresh sandbox.

His agent relies on programmatic tool calling (PTC), in which Claude's code runs in a code execution container and calls tools from there. A changed timestamp alone does not indicate a new container. In the Claude Cookbook PTC tutorial's example run (November 24, 2025, `claude-sonnet-4-6`, Python SDK), two consecutive API responses showed the same ID while the expiry moved slightly later, from 05:41:17 to 05:41:19 UTC:

```
[Container] ID: container_011CVSAwq5J4vNPi3A4P2Rwh
[Container] Expires at: 2025-11-24 05:41:17.467494+00:00

[Container] ID: container_011CVSAwq5J4vNPi3A4P2Rwh
[Container] Expires at: 2025-11-24 05:41:19.266670+00:00
```

Luis should log both values after every response, compare the container ID to confirm continuity, and read the expiry from the latest response.